Having linked his email, calendar and files, Jun, a nonprofit director, hesitates before delegating anything. His inbox is full of a campaign that ended last month, and he suspects an assistant reading it might get the wrong idea about what matters now.

Claude Duet, a proactive agent in research preview, works from a person's context, so setup includes a check once the tools are connected. The aim is to confirm that it can access the right information and is aligned with his priorities. Jun asks it directly:

- "What do you know about me and my work?"
- "Based on my last few weeks of work, what do you think my priorities are?"

He then corrects whatever is wrong, such as the finished campaign, and fills in gaps that might help Claude Duet going forward.